**Q: So my `spawn-runner` hook needs to know something about the session it's starting a runner for. How do I get labels or an ID through to it on a Claude Code self-hosted runner?**

A: Claude Code 2.1.328 added two flags for labels. `--metadata key=value` on `claude --environment` labels a session for the `spawn-runner` hook. `--hook-label` on `claude self-hosted-runner orchestrator` hands chosen session labels to that hook.

For identifying the session, the release changed two environment variables so that both are set: `CLAUDE_RUNNER_SESSION_UUID` and `CLAUDE_CODE_REMOTE_SESSION_UUID`. They are set for the session itself and for its `checkout`, `post-session` and `spawn-runner` hooks.